Chen maintains the test harness for an e-commerce team's automated Claude Code runs. She wants an alert whenever a job uses a model name that Claude Code doesn't know. Her first attempt compares each stderr line against one fixed string, which would break as soon as any detail changed.

Claude Code provides a stable marker for this. She should match on the `[claude-code:unrecognized_model]` prefix, skip the one space after it, and parse the rest as a one-line JSON object:

```text
[claude-code:unrecognized_model] {"model":"my-proxy-model","query_source":"sdk"}
```

At least two fields are always there. `model` is the model string as configured. `query_source` is the request path that used the model, for example `sdk` for the main conversation of a `-p` run, or a value starting with `agent:` for a subagent. Later versions of Claude Code can add fields, so her parser should ignore any field it doesn't expect.